Does trimming input still save money once prompt caching is enabled? In Anthropic's test of an issue-triage agent on an earlier Claude model, it did: the short run and the long run both got cheaper on top of caching when images were resized and tool definitions were loaded on demand through tool search. For screenshots and other vision inputs to the Claude API, the lever is image resizing. For fetched web pages padded with boilerplate, the matching lever is the web fetch tool's dynamic filtering.